**I'm mapping out what Claude can fetch from Claap. What are the read-side tools called?**

Claap's plugin listing in the Claude marketplace shows these retrieval tools:

```
get_company
get_company_view
get_contact
get_contact_view
get_deal
get_deal_view
get_email
get_recording
get_recording_transcript
get_recording_view
get_recordings
get_user
```

It also shows listing tools such as:

```
list_admin_automations
list_companies
list_company_fields
```

Going by their names, the `get_` tools cover companies, contacts, deals and recordings, each with a matching view tool, plus emails, users and recording transcripts. Note that `get_recording` and `get_recordings` are separate tools.